To dig through the request/response logs of an application on Claude in Microsoft Foundry, running queries and analyzing the results, reach for Azure Log Analytics. To follow error rates, latency and API usage, the matching service is Azure Monitor. To watch current Claude-related spend and project what is coming, turn to Azure Cost Management.